**What the Cloudinary MCP servers do**

The Cloudinary connector in the Claude marketplace is built on MCP (Model Context Protocol) servers. Its listing describes their role in one sentence: "The Cloudinary MCP servers enable you to upload, manage, transform, and analyze your media assets." By the listing's account, then, the servers cover four kinds of work on media, namely uploading, managing, transforming and analyzing. The listing's tagline names images and videos as the media in question.